**An approved estimate describes the actual run**

The approved cost estimate of an eval hill-climb on a Claude-powered app rests on three numbers: the rounds N, the reps R and the case count. Those presented numbers have to be the ones executed. Later decisions about reps or about how the data is split can raise the total. When the new total exceeds the spending ceiling the user accepted, the overrun is brought to the user before the loop goes any further.